**Q: A teammate insists prompt caching was proven to have zero effect on accuracy. Can I repeat that?**

Word it more carefully. In Anthropic's tau2-bench retail test (114 tasks, Claude Sonnet 5 at default effort, September 8, 2026, three runs per side), the pass rate was 79.2% uncached and 76.0% with cache breakpoints on the system prompt and latest message. Every cached run scored at or below every uncached run. However, the gap was under 4 tasks, and identical cached runs of that configuration ranged from 85 to 93 passes of 114 across days. The difference sat inside ordinary run-to-run spread, so the accurate statement is that the accuracy change was too small to measure at that sample size. The test proved neither a loss nor an exact tie.